An agent that remembers across sessions, along with the knowledge to build the same setup for one's own agents, is the stated outcome of a 45-minute workshop at Code with Claude. To get there, attendees begin by adding persistent memory to a Claude agent. The second step uses Dreaming, which in this exercise takes the agent's past transcripts and consolidates them in batch into structured recall. This workshop appears in the Code with Claude schedule as "Agents that remember."